**Q: Submitting a Zoom Commerce quote for provisioning is a PATCH on a fulfillment sub-path, separate from the normal update. Do I have that correct?**

You do. The Zoom Commerce API has two PATCH operations for quotes, both listed in the Commerce reference of the partner-built Zoom plugin in anthropics/knowledge-work-plugins:

```
PATCH /commerce/quotes/{quoteReferenceId}
PATCH /commerce/quotes/{quoteReferenceId}/fulfillment
```

The first, operation ID `updateQuote`, updates a subscription quote for a Zoom partner. The second, operation ID `provisionQuote`, submits a subscription quote for provisioning. Each one takes `quoteReferenceId` in the path, and both belong to the Quote tag. Check the Zoom API Hub operation page for each call's exact scopes before implementing it.